**Worked example: planning a 2,000-file import into the Claude Files API**

A research team wants to load 2,000 reports into the Files API and later ask Claude about them through the Messages API. Four constraints shape the plan.

**Cost.** The import itself costs nothing. Uploading, downloading, listing, reading metadata and deleting are all free operations. Charges begin when a Messages request uses a file, because the file's content is priced as input tokens.

**Time.** File-related API calls are limited to approximately 500 requests per minute. At one call per report, 2,000 uploads need about four minutes at the very least, and listing or metadata calls made during the import are file-related calls too. A team that needs more throughput can request a higher limit from sales@anthropic.com.

**Space.** No single file may exceed 500 MB; a larger one is refused with a 413 error. The organization as a whole has 1 TB. If the reports average 20 MB, the import adds roughly 40 GB, far below that ceiling. An organization that has already reached 1 TB receives a 400 error instead, so the two size failures have different status codes.

**Usability.** Passing the upload checks does not prove that a file can be read in a request. A plain text file of 500 MB is within the per-file limit, yet a `/v1/messages` request that references it returns a 400 error because the file is larger than the context window. The team therefore splits its largest text reports into smaller files before uploading, and references only the parts that each question requires.